`.run()` on the TypeScript SDK's `EnvironmentWorker` is the always-on loop for a self-hosted Claude Managed Agents environment. It uses the built-in toolset by default and continues until cancelled, here through an `AbortController` tied to SIGTERM and SIGINT.

```typescript
import Anthropic from "@anthropic-ai/sdk";
import { EnvironmentWorker } from "@anthropic-ai/sdk/helpers/beta/environments";

const environmentKey = process.env.ANTHROPIC_ENVIRONMENT_KEY!;
const environmentId = process.env.ANTHROPIC_ENVIRONMENT_ID!;
const client = new Anthropic({ authToken: environmentKey });
const ctrl = new AbortController();
process.once("SIGTERM", () => ctrl.abort());
process.once("SIGINT", () => ctrl.abort());

await new EnvironmentWorker({
  client,
  environmentId,
  environmentKey,
  workdir: "/workspace",
  signal: ctrl.signal
}).run();
```

The class is imported from the SDK's beta helpers path.